**My plugin bundle is sitting at Scanning in the Claude directory portal. If the scan failed on GitHub's end, I have to resubmit, right?**

No. When a scan attempt fails on Anthropic's side or on GitHub's side, the Claude directory retries it, so you don't resubmit for that reason.

The **Scanning** status in the developer portal (claude.ai/directory/manage) means your plugin bundle was submitted and its security scan is either waiting to start or already running. Anthropic acts next, and there's nothing to do on your side. If the scanner couldn't fetch or accept the plugin, you would see **Needs changes** instead, and that status is the one that asks you for a fix.